**The `id` field of a Skill object**

`id` is the string field of a Claude API Skill object that uniquely identifies the Skill. It appears in the response of the Create Skill endpoint, `POST /v1/skills`, with a value like `skill_01JAbcdefghijklmnopqrstuvw`. That sample shows one shape only: the format and the length of Skill IDs may change over time, so code that stores or checks them should not assume a fixed pattern.